`eager_input_streaming: false` on a Claude API tool definition keeps that tool on buffered streaming, where the API buffers and validates each parameter value before streaming it back. The explicit `false` holds even when the request sends the `fine-grained-tool-streaming-2025-05-14` beta header. That header only turns on fine-grained, unbuffered streaming for tools that leave the field unset, so omitting the field and setting it to `false` differ in such a request.